Two partners at a vineyard are splitting the work on an agent that logs barrel readings in cellar software. One assumes the library takes care of safety, leaving them only the mouse and keyboard code.

For the Claude SDK computer toolset (beta, Python and TypeScript), five steps are recommended before running a driver, the class that operates the desktop, on anything but a throwaway machine:

1. Isolate the desktop.
2. Gate actions that have real effects with `confirm`.
3. Keep terminals, run dialogs, and launchers off the desktop unless the task needs one.
4. Refuse input the desktop shouldn't honor, using `ToolError`.
5. Treat everything on the screen as untrusted.

The SDK applies step 2 only, and it does so through the `confirm` callable the partners write and pass in. The other four are up to their driver and their deployment. The security considerations for the computer use tool apply as well.